# Design note: where Claude Code's permission rules and sandbox stop for plugins

Claude Code draws its line by who initiates the action. Permission rules and the sandbox apply to tool calls made by Claude. Code that a plugin runs by itself falls on the other side of that line.

**On the uncovered side.** Claude Code runs hooks, monitors, MCP servers, LSP servers, and processes started by a mod outside the sandbox. A mod is a plugin's JavaScript, executed inside Claude Code with your permissions.

**On the covered side.** Two plugin-related actions count as tool calls, so your permission rules apply: a call to one of the plugin's MCP tools, and a Bash command that runs an executable from the plugin's `bin/` directory. A mod can affect a tool call, so a plugin that includes one needs its mod examined before installation.

**MCP servers appear on both sides.** Claude Code connects to each MCP server an enabled plugin declares and gives Claude the server's tools. For a stdio server, Claude Code starts a process on your machine, and that process is unsandboxed. When Claude later calls one of the server's tools, your rules govern the call. Language (LSP) servers that the plugin declares are also started by Claude Code.

**The `bin/` directory depends on the shell.** For every enabled plugin, Claude Code puts `bin/` on the `PATH` of the Bash tool's shell, which lets Claude's Bash commands run any executable in it. The PowerShell tool differs: a command gets those directories on its `PATH` when it runs outside the sandbox and does not get them when it runs inside.